**My understanding is that the Drata plugin for Claude isn't just for reading data and can add new records too. Have I got that right?**

You have. The Drata plugin in the Claude marketplace provides four create tools:

- `Drata_createControl`
- `Drata_createEvidence`
- `Drata_createRisk`
- `Drata_createVendor`

Going by their names, these cover controls, evidence, risks and vendors, four of the areas that Drata's listing says its MCP server handles inside the Drata platform. No other tool among the 24 listed has "create" in its name. Policies, personnel and devices, for instance, appear in the tool names only through list tools such as `Drata_listPolicies`, `Drata_listPersonnel` and `Drata_listDevices`.